Mei blocked `code.claude.com` in a Claude Tag bundle, but a colleague working at claude.ai/code can still reach it through the self-hosted Agent Proxy, which allows that host by default.

The bundle's **Everywhere** switch is the thing to check. Sessions outside Slack that run on a person's own claude.ai account, such as claude.ai/code sessions or cloud scheduled tasks, get a bundle's host block when that switch is on. Mei turns it on for the bundle that holds the block.

A bundle's block covers only the sessions that the bundle applies to. If Mei wants the default-allowed Anthropic hosts blocked in sessions with or without a bundle, she writes a request hook for the proxy and checks how the hook matches hosts.